Following a team convention of prefixing files with their resource kind, an engineer on a crowdfunding platform creates `config/vault_production.yaml`. The sibling `config/environment_production.yaml` appears in the plan from `ant apply .`, but the vault does not.

Vaults are the one exception to name-based detection. `ant apply`, which builds Claude API resources from files, does not take the kind from a name such as `vault_staging.yaml`, because other tools name their secrets files `vault.yml`.

Either of two fixes works. The engineer can move the file into the `vaults/` directory, or leave it where it is and add a top-level `type: vault` line. In `vaults/production.yaml`, the content is short:

```yaml
display_name: Production
```

A vault's only fields are `display_name` and, optionally, `metadata`. Vault files need CLI version 1.34.0 or later.